A developer who is new to a large codebase can get it mapped and explained in a few seconds, by Anthropic's account, without picking out context files by hand. The tool that Anthropic credits with this is Claude Code, which works out project structure and dependencies through agentic search. Anthropic's product page files the capability under "Code onboarding" and illustrates it with an overview of the Excalidraw codebase.